Platform-level overrides are the first of four levels that determine feature access in a Claude Enterprise organization. With an override, Anthropic force-enables or force-disables a feature for the organization as part of its contract. These overrides can't be changed in organization settings. The levels that follow them are the organization-level setting, custom role permissions, and the user-level setting.